**Q: If a skill in Anthropic's Small Business plugin lists a connector as "required," I can't use that skill until I connect it. Right?**

No. The plugin's connector map, the reference its `smb-router` skill uses, says that every skill works with zero connectors. In that map, "required" has a narrower meaning: the connector is needed for the *connected* path, the version of the skill that works through a linked tool. Each skill also has a zero-connector fallback, and that fallback is always available. `cash-flow-snapshot` lists a ledger or a payments connector as required, yet it also runs from a CSV upload. `inbox-manager` lists Gmail or Microsoft 365 as required, yet it accepts pasted or forwarded email text.